# Design note: running Claude Code through an Anthropic-compatible gateway

**Context.** Developers will point `ANTHROPIC_BASE_URL` at a gateway that is compatible with the Anthropic API. This note records four configuration choices for Claude Code.

**Model picker.** Gateway model discovery is off by default. We set `CLAUDE_CODE_ENABLE_GATEWAY_MODEL_DISCOVERY=1`, so the `/model` picker is filled from the gateway's `/v1/models` endpoint.

**Allowlist.** Discovery does not bypass restrictions. An `availableModels` allowlist that the session receives still filters whatever the gateway reports. Administrators deliver that list through MDM (mobile device management) or a managed settings file. Server-managed settings can take precedence, so if they are in use, the list must also be set there, after checking where it applies.

**Tool streaming.** Fine-grained tool streaming sends tool inputs as Claude generates them. Claude Code leaves it off by default whenever an `ANTHROPIC_*BASE_URL` variable points at a gateway or proxy. We set `CLAUDE_CODE_ENABLE_FINE_GRAINED_TOOL_STREAMING=1`, which enables it for new conversations, because long file writes can otherwise look stuck.

**Effort.** We prefer each model's own default. Giving `CLAUDE_CODE_EFFORT_LEVEL` the value `auto` (or `unset`) stops Claude Code from sending an effort level, and the API applies its default for the model.

**Developer configuration**, in `~/.claude/settings.json`:

```json
{
  "env": {
    "CLAUDE_CODE_ENABLE_GATEWAY_MODEL_DISCOVERY": "1",
    "CLAUDE_CODE_ENABLE_FINE_GRAINED_TOOL_STREAMING": "1",
    "CLAUDE_CODE_EFFORT_LEVEL": "auto"
  }
}
```

Values under `env` apply every time `claude` runs, however it was launched. The allowlist is absent from this file on purpose, since it travels through the administrator's channels described above.